**Committing to a diagnosis versus hedging**

An answer such as "could be many things" is the outcome that a good system prompt should prevent in one exercise of Anthropic's `agent-sdk-workshop`. The mock incident has a findable answer: a deploy precedes an error spike, runbook RB-001 matches the situation, and the recommendation is a rollback. Whether the prompt leads the agent to discover and stand behind that chain is the central question of the SRE / Incident Response Agent breakout.